**Q: Which Claude Platform workspaces accept a customer-managed key?**

Two kinds do. A customer-managed encryption key (CMEK) can be attached to a workspace with **Standard data retention**, which is 30 days, or to a workspace that uses Enterprise Frontier Safeguards (EFS, in beta). Those are the only options.

CMEK encrypts stored data, which explains the list. A Standard workspace retains data, and with EFS, Anthropic encrypts your Sealed Safety Data under your key before writing it to your bucket. A workspace on legacy zero data retention (Legacy ZDR) doesn't qualify, because Anthropic doesn't store prompts or responses there.